# Questions about relying on Claude Code hooks from the Enterprise Admin Console

These answers concern `hooks` and `statusLine` JSON that the Enterprise Admin Console delivers to Claude Code 2.1.336 or later.

**Will Claude Code tell me if I mistype something inside a hook?**
Not for a misspelled name or matcher. Writing `onfailure` in place of `onFailure` produces no warning, and neither does a misspelled matcher, the pattern that selects the tool calls. Test with a change that the hook is supposed to block.

**Can a hook let a tool call through without a prompt?**
Yes. An answer of `allow` makes Claude Code run the call without asking the developer, unless a deny or ask rule matches it. By default, a Bash command approved this way runs outside the sandbox.

**Can a developer avoid the hooks in the terminal?**
Two ways are signing out and launching `claude` with `--bare`. To prevent both, require the sign-in with managed settings. With that in place, Claude Code refuses `claude --bare`, and a developer who isn't signed in is refused a session on a cloud provider or a gateway.

**We use a gateway. Do the hooks still apply?**
Not in one configuration. Suppose **Gateway-managed Claude Code** is turned on with **Interactive sign-in** and no identity provider. After a developer runs `/login` in Claude Code, the gateway's own settings apply. From then on, the console's `hooks` don't apply and neither does its `statusLine`, whichever computer the developer uses.